Two `Verified` lines are a failing result for a Claude Enterprise MCP tunnel release, and it must stay undeployed. A line prints only when an artifact passes both `cosign verify` and `cosign verify-attestation --type slsaprovenance1`, and there are three artifacts: the chart, `tunnel-gateway`, and `tunnel-client`. Once all three print, deploy by the same digests. The loop below needs cosign 3 or later and digests from the MCP tunnel releases page.

```bash
(
  set -- \
    --certificate-identity-regexp '^https://github\.com/anthropics/(mcp-gateway|tunnel)/\.github/workflows/publish\.yml@refs/heads/main$' \
    --certificate-oidc-issuer https://token.actions.githubusercontent.com
  for REF in \
    us-docker.pkg.dev/anthropic-public-registry/charts/tunnel@<chart-digest> \
    us-docker.pkg.dev/anthropic-public-registry/images/tunnel-gateway@<gateway-digest> \
    us-docker.pkg.dev/anthropic-public-registry/images/tunnel-client@<client-digest>
  do
    cosign verify "$@" "$REF" > /dev/null &&
      cosign verify-attestation --type slsaprovenance1 "$@" "$REF" > /dev/null &&
      echo "Verified $REF" || exit 1
  done
)
```